**Q: My coworker says I can share my Claude skills, but there's no Share button anywhere. What's missing?**

Sharing exists on Team and Enterprise plans, and the "Share" button appears only once an owner has enabled at least one sharing toggle in Organization settings > Plugins & skills, on the "Policy" tab.

The Skill sharing toggle is on by default for Team plans and for Enterprise plans that haven't set a skills preference. Organizations with HIPAA readiness or other regulated configurations have skills and skill sharing off by default, though an admin can enable them. The toggle for sharing with groups (Enterprise only) also starts off.

If your organization uses custom roles, your role additionally needs the Share skills with groups capability. Ask your organization owner to check these.